Playwright MCP, Microsoft's browser automation plugin in the Claude marketplace, drives a browser through structured accessibility data rather than through screenshots. Claude works directly with the page's accessibility tree, which is the structured accessibility data for that page. The plugin's marketplace listing says this design provides fast, lightweight automation that does not require vision models, and it describes the resulting interactions as deterministic and reliable.